Someone reviewing a proposed deterministic detector gets the SQL predicate, the citation it rests on, the exposure formula and the outcome of its false-positive sweep. The entry also carries an id (the next free dNN), a scheme name, a stub `dNN-*.js` body and the reason that D1-D22, the 22 existing detectors, miss the pattern. Anthropic's anthropics/healthcare fraud-detection skill collects these entries in `proposed-detectors.md`.